**The PostToolUse formatter hook as a first hook**

A PostToolUse formatter hook runs your code formatter automatically in Claude Code, so you do not have to run it by hand after every file change. Anthropic's December 11, 2025 article on configuring hooks calls it a good first choice "since the feedback is immediate and visible." The recommendation is part of broader advice for building hooks, the custom shell commands triggered by session events: begin with a single simple one that solves an actual friction point, get it working, and expand from there.